**Finding usage reports and logs for Zoom Video SDK**

A developer who needs cloud recording usage, daily usage, operation logs, a telephone report or webhook logs from Zoom Video SDK has five endpoints to choose from, and all of them use GET. Each path begins with `https://api.zoom.us/v2` followed by `/videosdk/report/`, and ends in `cloud_recording`, `daily`, `operationlogs`, `telephone` or `webhook_logs`. The partner-built Zoom plugin in anthropics/knowledge-work-plugins lists these five together in its rest-api skill, in the reference file `video-sdk-api.md`, under the tag named Video SDK Reports.